**The no-tokens rule for MCP tools**

The no-tokens rule is one of the setup steps for the owner of an MCP server that a self-hosted Claude Managed Agents deployment calls with access tokens obtained from workload authorization grants. It covers two places. Tokens stay out of tool results, meaning what a tool returns, and they stay out of tool descriptions, meaning the text that describes a tool.